Claude Managed Agents, the prebuilt agent harness on Claude Platform, offers two sandbox options. The first is a Linux container hosted by Anthropic. The second is a self-hosted sandbox, which the developer hosts instead. The Messages API, which gives direct access to Claude models, handles this differently: developers who use it bring their own sandbox.